**An MCP server connects halfway through a session and brings new tools. How do I expose them without breaking Claude's earlier thinking?**

Leave `tools` alone and add the new tools in a system message. On Claude models with preserved thinking, such as Claude Sonnet 5.6 and Claude Haiku 5.5, `tools` is part of each thinking block's prefix, together with `system` and the earlier messages. A prefix check compares that content whenever you send thinking blocks back, and changing `tools` makes all existing thinking invalid.

The same fix covers other tool changes. If your code adds, removes, or rewords a tool, stop changing `tools`, and add or remove tools in a system message, a `role: "system"` entry in `messages`.